**Q: A colleague told me Claude Code's usage metrics include snippets of our prompts and file names. True?**

Your colleague is mistaken. Claude Code's usage metrics never include your code, your prompts, or file paths. They cover latency, reliability, and usage patterns, and they are sent over TLS to Anthropic and to third-party logging infrastructure.

To opt out of metrics anyway, set this environment variable:

```
DISABLE_TELEMETRY=1
```

Be aware of the side effect: setting `DISABLE_TELEMETRY` also disables feature-flag evaluation, which can make Claude Code's Remote Control feature unavailable.